An accreditation ID lets universities skip the registration number that companies give when applying for Enterprise Frontier Safeguards, Anthropic's beta program; private and public universities alike collect one. A government web page naming the applicant is the extra item for public bodies and for public universities, and both of those types can skip the majority owner and the finance figure. Public bodies, government agencies for example, can drop the registration details altogether, whereas universities drop just the number.